**The overnight check that was skipped**

Sofia, a release manager, used `/loop` in a Claude Code background session so that Claude would wake up repeatedly and look at a deployment. In the morning one check is missing, and the session shows:

```
This session restarted <time> after its next /loop wakeup was due, so that wakeup will not fire
```

A wakeup is the next moment at which the `/loop` is due to run. Her background session restarted after that moment had already passed, and `<time>` shows how late the restart came. In that case Claude Code does not fire the overdue wakeup. Sofia therefore shouldn't wait for it to arrive late. If she still wants the result of that check, she has to get it another way, such as asking Claude for it directly.